**Choosing how long an organization's Claude data is kept**

Every quarter, Daniel, who runs IT for a logistics company, sends a message asking all employees to go through Claude and delete their old conversations. Some people do it and most forget. He would rather decide on a time frame for the organization than chase individuals.

Custom retention timelines fit this goal. A retention timeline is the length of time that data is kept, and Claude Enterprise plan customers can set custom ones for their organization's data. Anthropic offers this option to Enterprise plan customers, so the first thing for Daniel to confirm is that his company is on Enterprise.

His reminder was also doing less than he assumed. On Team and Enterprise plans, a user who deletes a chat removes it from their visible history, while Anthropic also retains data in its backend systems.